# One thread, one model: how server-side fallback fits Claude message threads

A message thread (beta, header `message-threads-2026-08-12`) keeps a Messages API conversation on the server for a short time. A create request stores the full conversation, and each continue request sends only the new messages plus the previous response `id`. On the Claude API, threads can be combined with server-side fallback, in which the `fallbacks` parameter lets another model answer a request in place of the one you asked for.

The combination has limits because a thread keeps a single model. When a fallback model writes a turn, your application receives the response as usual, but the API does not store that turn. Its `id` is therefore no valid starting point for a continue request.

Whether a thread uses fallback is settled at creation. Either every request of the thread carries `fallbacks` or none does. The value may differ from one request to the next, so only the presence of the parameter is fixed. A continue request that introduces `fallbacks` on a thread created without it, or omits it on a thread created with it, fails with a 400 error and the code `thread_fingerprint_mismatch`.

Sending `fallbacks` also does not guarantee that each fallback model gets tried. The API has to rebuild the thread's conversation for a fallback model, and when it can't, it passes over that model without raising an error. Claude Opus 5.5 might be skipped on a Claude Opus 5.6 thread, and Claude Sonnet 5.5 might be skipped on a Claude Sonnet 5.6 thread. If the requested model refuses and no fallback model remains, the refusal is the response you get. To reach a skipped model, send the full conversation without a thread.